Monitoring setup in a Claude Console organization is guarded by the Admin API's sensitive action rule, which calls for a short-lived `org:admin` access token. For OpenTelemetry, a script adds a destination with `POST /v1/organizations/telemetry_destinations`, then covers or uncovers a workspace with `POST` or `DELETE` on `/v1/organizations/telemetry_destinations/{destination_id}/workspaces/{workspace_id}`. It tests the destination with `POST /v1/organizations/telemetry_destinations/{destination_id}/test`, and changes or deletes it with `POST` or `DELETE` on `/v1/organizations/telemetry_destinations/{destination_id}`. The exception for API keys lets some keys do this, but a Console Admin API key still cannot add, change, delete or rescope a destination.